**Planning table columns before the first request**

Kenji is designing a database table for a property management firm's dashboard. Each row will describe one execution of an agent deployed through Claude Managed Agents, and he needs to know what data comes back before he names any columns.

The data comes from the Claude API's beta Get Deployment Run endpoint, `GET /v1/deployment_runs/{deployment_run_id}`, which returns a deployment run, the record of a single deployment execution. The example 200 response has eight top-level fields:

- `id`
- `agent`
- `created_at`
- `deployment_id`
- `error`
- `session_id`
- `trigger_context`
- `type`, set to `"deployment_run"`

In that example, `agent`, `error` and `trigger_context` are nested objects and the other five are strings, with `created_at` shown as `"2019-12-27T18:11:19.117Z"`. Kenji adds no column for session progress, because a deployment run records session creation success or failure without lifecycle tracking.